# Troubleshooting: Inference hooks activities stopped appearing in the Compliance API feed

**Symptom.** Your organization uses Inference hooks, in which its own endpoint returns an allow or deny verdict on requests. The Claude Compliance API endpoint `GET /v1/compliance/activities` used to show per-request outcomes, and now they have stopped. Those outcomes are `inference_hooks_request_denied`, for a request that inspection denied and blocked, and `inference_hooks_request_failed_open`, for a request that went ahead uninspected because no verdict could be obtained and the configuration is set to fail open.

**One cause to check.** Look for `inference_hooks_circuit_breaker_tripped`. It is recorded when calls to your endpoint cross a failure threshold and inspection is suspended automatically to protect live traffic. During the trip, no per-request Inference hooks activities are recorded. Requests follow your failure handling setting: fail open lets them through uninspected, and fail closed rejects them.

```http
GET /v1/compliance/activities?activity_types[]=inference_hooks_circuit_breaker_tripped&activity_types[]=inference_hooks_config_updated&activity_types[]=inference_hooks_signing_secret_generated
```

**Recovery.** Inspection resumes by itself when your endpoint again gives a valid allow or deny answer to Anthropic's test request, at least 3 minutes after the trip. An administrator can also re-enable inspection to end the tripped state.

**If the endpoint is healthy but inspection is still off.** Automatic recovery is cancelled when an administrator saves the Inference hooks settings after the trip, even with nothing changed, or generates a new signing secret. Inspection then stays off until an administrator re-enables it. The query above helps here: `inference_hooks_config_updated` marks a configuration being created or updated, and `inference_hooks_signing_secret_generated` marks a new request signing secret. If the configuration was removed altogether, the feed shows `inference_hooks_config_deleted`.